# Design note: what `sshHostAllowlist` controls in Claude Desktop on 3P

**Context.** Developers keep code on development servers, build boxes and cloud workstations. SSH remote sessions in Claude Desktop on third-party (3P), version 1.40609.0 or later, let them work on it without copying it: the Code session's interface remains on the device, while the Claude Code engine edits files, runs commands and calls the inference endpoint from the host. The managed configuration key `sshHostAllowlist` decides which hosts users can connect to.

**Options.**

| Value | Result |
| - | - |
| Unset | Off, unless Claude Code managed settings on the device have an `sshHostAllowlist` that allows hosts |
| `[]` | Off; from an administrator, it also overrides that Claude Code allowlist |
| `["*"]` | Any host |
| `["build01.corp.example.com", "*.dev.example.com"]` | Only hosts that match an entry |

Leaving the key out and sending an empty array are not equivalent. To keep the feature off whatever the device's Claude Code settings say, deliver `[]`. A value that isn't an array of strings is treated as `[]`.

**Decision.** Use an explicit list of trusted hosts. Before setting it, verify that the inference credential kind works on a remote host, check the hosts against their requirements, and make sure devices have the OpenSSH client; Windows devices have further requirements. In the in-app configuration window, the key is in the **Code surface** section and is shown while Code is enabled.

**Limits.** The allowlist governs only the connections that Claude Desktop makes. A user at a terminal on the same device can still reach other machines over SSH. Restricting that, or setting any hard boundary, takes network controls.